**Which webhook field feeds GetDeploymentRun?**

*I'm piping Claude Managed Agents events into our team chat. For the events about scheduled runs I want the full record, but I can't tell which ID in the payload to use. The deployment's?*

Use the run's ID rather than the deployment's. In a Claude Managed Agents (beta) `deployment_run.*` webhook event, `data.deployment_run_id` holds the run ID. Put that value in the path of GetDeploymentRun, which retrieves that single run:

```
GET /v1/deployment_runs/{deployment_run_id}
```

Run IDs begin with `drun_`, while `depl_` IDs identify the scheduled deployment itself. The record you get back describes one trigger attempt and carries either the created `session_id` or an `error.type`, and either one can go into your chat message.